Session events are the way to follow an agent's progress in Claude's Managed Agents. They are the option to reach for there because thinking titles, the beta status lines that stream while Claude thinks, are offered only on the Messages API. On the Messages API, titles are switched on through `thinking.display`. An agent has no `thinking` field, which leaves it with no display setting where `"titles"` could go.